The video code in a small studio's Windows podcast-interview app has spread across several event handlers, and its maintainer wants one object that owns the job of showing, hiding and arranging everyone's picture.

The Zoom plugin's Windows video-rendering example, in Anthropic's knowledge-work-plugins repository, defines such an object: a `VideoCanvasManager` class for the Zoom Video SDK's Canvas API, which lets the SDK render video directly to an app's window. It is constructed from a parent `HWND` (a Windows window handle) and an `IZoomVideoSDK*`, and it has five public methods besides its constructor and destructor.

```cpp
VideoCanvasManager(HWND parentWindow, IZoomVideoSDK* sdk);
~VideoCanvasManager();

void SubscribeToSelf();
void SubscribeToUser(IZoomVideoSDKUser* user);
void UnsubscribeFromUser(IZoomVideoSDKUser* user);
void UnsubscribeAll();
void UpdateLayout();
```

`SubscribeToSelf()` handles the local user's video, while `SubscribeToUser(user)` and `UnsubscribeFromUser(user)` deal with a remote user. `UnsubscribeAll()` performs cleanup, and `UpdateLayout()` handles layout.